An Agent SDK application that needs to know why Claude Code refused to resume a session into its git worktree, the session's separate working directory, doesn't have to rely on a non-zero exit alone. From v2.1.260, running with `--output-format stream-json` also delivers the refusal on stdout, while earlier versions emitted no `result` message for it. Look for the `result` message whose subtype is `error_during_execution` and read its `errors` array, which repeats the error text.